# Which tool defaults to keep and which to override in Claude Managed Agents

Tool configuration in Claude Managed Agents mixes a default worth keeping with settings that should be written out. The sections below take them in turn.

## Override: the bare toolset

`agent_toolset_20260401` is the prebuilt toolset. It contains `web_search` and `web_fetch` alongside `grep`, `glob`, `edit`, `write`, `read` and `bash`. An entry of only `{type: agent_toolset_20260401}` activates all eight, so the agent has web access until both web tools are disabled by name.

## Set explicitly: networking

The environment is the sandbox configuration, and its `networking` setting should always be stated. Among its choices, `limited` alone constrains the web tools, which then reach only the hosts in `allowed_hosts`. Any other choice leaves `web_search` and `web_fetch` unrestricted. Under `limited` with no hosts listed, those tools return no page or search result.

## Set explicitly: the toolset's permission policy

The policy goes in the toolset's `default_config`:

```yaml
type: agent_toolset_20260401
default_config: {permission_policy: {type: auto}}
configs: [{name: web_fetch, enabled: false}, {name: web_search, enabled: false}]
```

Under `auto`, the server decides each call's fate:

| Server's judgment | Result |
|---|---|
| Safe | The call runs |
| High-risk | The call is denied |
| Cannot judge | The call pauses |

Since calls judged safe run without review, a tool that a person has to see first is given `always_ask`.

## Keep: the MCP default

`mcp_toolset`, the toolset for MCP servers, defaults to `always_ask`. The recommendation is to leave that policy unchanged, including when the prebuilt toolset is on `auto`.